Marcus is a field geologist working from a site with a weak mobile connection. He sends a large request to the Claude API, waits, and gets an error. Before trying again, he wants to know whether part of the work already went through.

The response shows HTTP status 400 and the error code `request_body_timeout`. The Claude API beta reference states that the request body did not finish arriving in time, "so nothing was done." None of his request was acted on.

Two fixes are given: send a smaller body, or send it over a faster connection. Marcus can trim what he sends from the site, or wait until he reaches a better network and send the full request from there. The error's `details` field is a `BetaRequestBodyTimeoutErrorDetails` object with `error_code: "request_body_timeout"`.